**Availability of the effort-change system message**

The effort-change system message, `{"role": "system", "content": [], "output_config": {"effort": ...}}`, adjusts effort in a Claude API conversation while preserving the prompt cache. It requires the beta header `mid-conversation-output-config-2026-07-01` and one of these models: Claude Fable 5.1 or 5.2, Claude Mythos 5.1 or 5.2, Claude Opus 5, 5.5 or 5.6, Claude Sonnet 5.5 or 5.6, or Claude Haiku 5.5 with thinking on only. Claude Opus 4.8, Claude Fable 5 and Claude Mythos 5 are absent from that list, although all three accept ordinary mid-conversation system messages.